The `User-Agent` header is recommended for integrations built on the Claude Code Analytics API, the Admin API endpoint for daily Claude Code usage metrics. Setting it helps Anthropic understand usage patterns. An example value gives the application's name, its version and a URL:

```text
User-Agent: YourApp/1.0.0 (https://example.com)
```